**Claude Agent SDK (Python): pip install on macOS or Linux**

The Python Claude Agent SDK installs with pip on macOS or Linux in three steps: create a virtual environment, activate it, and install the package.

```bash
python3 -m venv .venv
source .venv/bin/activate
pip install claude-agent-sdk
```

The first command creates the environment in `.venv`, the second activates it, and the third installs `claude-agent-sdk`. These commands are for macOS and Linux; Windows uses different ones to create and activate the environment.